Picture first, words second is the ordering shared by the URL and base64 patterns for sending images to the Claude API from TypeScript. A developer builds the user message's `content` as an array, opens it with the image block, and follows with a text block containing the instruction or question. The method that receives this message is the same one used for text-only requests, `client.messages.create`.

```typescript
content: [
  { type: "image", source: { type: "base64", media_type: "image/png", data: imageData } },
  { type: "text", text: "What's in this image?" },
]
```